# Telling Claude Desktop on 3P where an MCP server's OAuth sign-in happens

Administrators of Claude Desktop on 3P define MCP servers under the managed configuration key `managedMcpServers`. A remote entry, one whose `transport` is `http` or `sse`, can carry an `oauth` object. When that object uses the mode called **Bring your own client** (`oauth.mode` set to `byo`), the organization supplies an OAuth client that it registered, and three kinds of setting identify the sign-in server.

**Issuer URLs.** `oauth.authorizationServer` is a JSON array of strings. Each string is an issuer URL that the sign-in is allowed to use. Presets fill it in ahead of time, and an administrator who is unsure of the value can ask the identity provider (IdP) admin.

**Explicit endpoints.** `oauth.authorizationUrl` and `oauth.tokenUrl` exist only for IdPs that publish no `.well-known` discovery document. They form a pair, so one is never set without the other, and they need `oauth.clientId`.

**A Microsoft Entra tenant.** `oauth.tenantId` is mandatory for a single-tenant Entra app. It stays blank for a multi-tenant app and for any IdP that is not Microsoft's. GCC High and DoD tenants are an exception: they leave `tenantId` unset and set `authorizationServer` to `["https://login.microsoftonline.us/<tenant-id>/v2.0"]`.

A fourth setting, `oauth.scope`, says what the sign-in asks for. It is one string with the scopes separated by spaces. If it is missing, the app requests the scopes that the MCP server advertises. It becomes required once the entry uses `tenantId`, `autoConnect` or `omitResource`. A single-tenant Entra entry therefore has both `tenantId` and `scope`:

```json
{
  "name": "example-server",
  "transport": "http",
  "url": "https://mcp.example.com/mcp",
  "oauth": {
    "mode": "byo",
    "clientId": "<client-id>",
    "tenantId": "<tenant-id>",
    "scope": "api://<app-id>/<scope>"
  }
}
```